A medical student collects underlined passages from her reading and wants to find, add, fix and remove them through Claude, and to pull up her daily review as well. The Readwise plugin for Claude has six tools for this, all starting with readwise_:

```
readwise_search_highlights
readwise_create_highlights
readwise_list_highlights
readwise_update_highlight
readwise_delete_highlight
readwise_get_daily_review
```

The first five act on Readwise highlights: searching them, creating them, listing them, updating one and deleting one. The last fetches the daily review. A mistyped highlight falls to readwise_update_highlight, and one she no longer wants falls to readwise_delete_highlight. These six form the Readwise half of the plugin's naming; its remaining tools carry the reader_ prefix and work with Reader.